# Design note: the weather API layer of the Kotlin MCP server

The quickstart weather server for the Model Context Protocol (MCP), built with the MCP Kotlin SDK, gets its data from the National Weather Service API through a single Ktor client.

```kotlin
val httpClient = HttpClient(CIO) {
    defaultRequest {
        url("https://api.weather.gov")
        headers {
            append("Accept", "application/geo+json")
            append("User-Agent", "WeatherApiClient/1.0")
        }
        contentType(ContentType.Application.Json)
    }
    install(ContentNegotiation) {
        json(Json { ignoreUnknownKeys = true })
    }
}
```

**Shared settings sit in `defaultRequest`.** The base URL, the two headers and the JSON content type are declared once, so a helper supplies only a path:

```kotlin
suspend fun HttpClient.getAlerts(state: String): List<String> {
    val alerts = this.get("/alerts/active/area/${state.uppercase()}").body<AlertsResponse>()
    return alerts.features.map { feature ->
        """
            Event: ${feature.properties.event}
            Area: ${feature.properties.areaDesc}
            Severity: ${feature.properties.severity}
            Status: ${feature.properties.status}
            Headline: ${feature.properties.headline}
        """.trimIndent()
    }
}
```

The helper suspends, uppercases the state, decodes the response into `AlertsResponse`, and yields one block of text per alert feature.

**Dependencies behind this layer.** Next to the MCP Kotlin SDK, `build.gradle.kts` lists three Ktor 3.2.3 artifacts: `io.ktor:ktor-client-cio`, `io.ktor:ktor-client-content-negotiation` and `io.ktor:ktor-serialization-kotlinx-json`. The one remaining dependency is `org.slf4j:slf4j-simple` at 2.0.17.

**Plugins.** Response types such as `AlertsResponse` are data classes marked `@Serializable`, and the build applies `kotlin("plugin.serialization") version "2.3.20"`, the same version as `kotlin("jvm") version "2.3.20"`. The other two plugins are `id("com.gradleup.shadow") version "8.3.9"` and `application`, with the entry point set by `application { mainClass.set("MainKt") }`. Running `./gradlew build` verifies the setup.